**How do I add an undocumented field inside `metadata`, as opposed to the top level of the request? Anthropic Java SDK.**

Set it on the nested object's own builder. Nested header, query parameter, and body classes use `putAdditionalProperty()` for undocumented parameters. For `Metadata` on a Messages request, it looks like this:

```java
import com.anthropic.core.JsonValue;
import com.anthropic.models.messages.MessageCreateParams;
import com.anthropic.models.messages.Metadata;
import com.anthropic.models.messages.Model;

MessageCreateParams params = MessageCreateParams.builder()
    .maxTokens(1024L)
    .addUserMessage("Hello, Claude")
    .model(Model.CLAUDE_OPUS_5_6)
    .metadata(
        Metadata.builder()
            .putAdditionalProperty("secretProperty", JsonValue.from("42"))
            .build()
    )
    .build();
```

The value is a `JsonValue`, the SDK's type for JSON data. To read the property later, call `_additionalProperties()` on the nested built object, which here is the `Metadata` instance. Use only trusted input, as with the other `putAdditional` methods.